The lead-triage skill is part of Anthropic's Small Business plugin, which is kept in the anthropics/knowledge-work-plugins repository on GitHub. Its happy-path reference example works through a list of seven sample leads and ranks them by priority score. The ranking is made against the owner's ideal customer profile (ICP), meaning the kind of customer the business most wants. In the example, that profile is SaaS companies with 10–50 employees, and the top sample lead scores 78.